**Code already written, reasoning being lost: which subcommand?**

For an existing harness that needs to be scanned, measured, fixed and measured again, run `/claude-api preserved-thinking-migration`. It deals with preserved thinking, under which Claude Haiku 5.5, Claude Fable 5.1 and several other models have their `thinking` blocks invalidated by edits to earlier content. A developer who instead wants an explanation of the check, along with the append-only alternative for each kind of edit, gets that from the `migrate` subcommand of `/claude-api`.